**When saving deploys and when it does not**

Saving in the Claude Desktop in-app configuration window does not finish the rollout, because a device-management tool has to deploy the configuration afterwards. Before **Save Changes** in that window, **Test this connection** confirms that the server launches and reports its tools. The Enterprise Admin Console takes one step fewer, since its **Save changes** button is itself the deployment. Both routes apply to the local Microsoft 365 connector in Claude Desktop on 3P.